**Polling in the persistent workflow does not rule out notifications**

A client following the Task-based flow of SEP-2322 finds out that a task moved to `input_required` or `completed` by calling `tasks/get` repeatedly. Every status check illustrated in this Model Context Protocol proposal (Multi Round-Trip Requests, dated 2026-02-03) works by polling. An implementer who wonders whether polling excludes other mechanisms can note that the proposal leaves room for the optional feature it skips, named Task Status Notifications. The document describes the design at the time it reached Final status, so authoritative requirements come from the current MCP specification and its changelog.